**Q: Leaving tools and MCP aside, what else can be in the content of a Claude beta response in C#? I count text and thinking, and assumed that was all.**

Four more exist beyond those two. The non-tool variants of the Anthropic C# SDK's `BetaContentBlock` union, the type of each item in `BetaMessage.Content`, are `Text`, `Thinking`, `RedactedThinking`, `ContainerUpload`, `Compaction` and `Fallback`. Added to the twelve tool and MCP variants, these six make 18 in all.

Every variant has a matching `TryPick*` method that narrows the block to it, such as `TryPickRedactedThinking`, `TryPickContainerUpload` or `TryPickFallback`. `Compaction` deserves extra care: its `Content` is null if compaction failed, and it can hold secrets, so it should stay out of both displays and logs.